One tool is all that the Claude Marketplace listing names for a plugin whose stated purpose is searching and downloading premium images, videos, music and sound effects. That tool is called `search`, and it is the only entry under the listing's Tools heading. The plugin in question is Shutterstock, published on claude.com with the tagline "Spark ideas with Shutterstock."